**Architecture sketch: a cost-conscious Claude moderation tier for a large feed (Python SDK)**

*Goal.* Screen a high volume of short posts through the Claude API and act on each according to severity.

*Model.* Volume weighs heavily here. For 1 billion posts of 100 characters a month, Anthropic estimates $3,610 USD on Claude Haiku 5.5: $2,860 of input at $0.10/MTok plus $750 of output at $0.50/MTok, where MTok is a million tokens. Claude Opus 5 and Claude Opus 4.8 share one set of numbers, $5.00/MTok input and $25.00/MTok output, which makes $143,000 + $37,500 = $180,500 USD. Actual costs might differ from all three estimates. When cost is a concern, the smaller Claude Haiku 5.5 is an excellent choice.

*Call.* Each post becomes one user message holding the moderation prompt, `assessment_prompt`. Anthropic's example sends and parses it this way:

```python
import json
import anthropic

client = anthropic.Anthropic()

response = client.messages.create(
    model="claude-haiku-4-5-20251001",
    max_tokens=200,
    messages=[{"role": "user", "content": assessment_prompt}],
)
text_block = next(block for block in response.content if block.type == "text")
assessment = json.loads(text_block.text)
```

The example picks a Haiku model for lower costs. Its model ID is `claude-haiku-4-5-20251001`, whereas the $3,610 figure is priced for Claude Haiku 5.5, so a budget should state which model it covers.

*Routing.* A prompt that asks for a graded `risk_level` in place of a yes-or-no answer lets the tier vary its response and tune how aggressive it is. For example, high-risk posts can be blocked with no person involved, while an account with many medium-risk posts is flagged for a human reviewer.